tl;dv's automated sales playbook monitoring system is a feature powered by Claude that analyzes sales calls against defined or custom methodologies. MEDDIC is the example methodology given in the Claude case study on tl;dv, which describes the system as a first of its kind. tl;dv, a meeting intelligence platform, built the system as one of the new features it created after integrating Claude.